**Thinking blocks in tool-using Claude API applications**

Thinking blocks carry Claude's reasoning in the Claude API. They place a requirement on any application that pairs adaptive thinking with tool use: the application has to pass the blocks back correctly. The number of tool calls doesn't change this requirement, which holds for a single call and for several. Anthropic's cookbook entry "Use thinking with tools" covers how to combine the two features and how to return the blocks.